Twenty to thirty or more charts is the target for a full equity research initiation report under Anthropic's template, and they are spread through the text instead of being collected in a separate group. Revenue split by product or segment, revenue split by geography, and trends in financial performance receive particular emphasis. The figure, written "20-30+ CHARTS", is one of the usage notes in `report-template.md`, which the initiating-coverage skill includes in the anthropics/financial-services repository.